**Q: Can someone list the MCP auth discovery steps from start to finish? I keep mixing up the two metadata fetches.**

The example flow in the Model Context Protocol (MCP) specification, version 2026-07-28, runs in five stages:

1. The client sends an MCP request without a token, and the MCP server returns HTTP 401 Unauthorized.
2. The client gets protected resource metadata from the MCP server, which gives the authorization server URL.
3. The client gets authorization server metadata from the authorization server.
4. The OAuth 2.1 authorization flow happens, and a token request to the authorization server returns an access token.
5. The client sends MCP requests with the access token.

The two fetches differ by host: resource metadata comes first, from the MCP server, and authorization server metadata comes second, from the authorization server.